The `cold-start-interview` skill of the privacy-legal plugin in Anthropic's claude-for-legal repository has a path for practices outside its standard categories, such as international arbitration, public international law, amicus-only work, academic consulting, a pro bono panel, tribal court, military justice or maritime. Claude invites the user to describe the practice in their own words, builds the practice profile from that free-form description, and flags which template fields were filled, adapted, or left empty because they don't apply. The skill's stated reason: "A profile built from a forced fit is worse than a sparse profile built from what's actually true."